**Q: I'm new to building on Zoom with Unreal and someone pointed me at Anthropic's knowledge-work-plugins repo. Is there anything in there that covers Unreal, or is it only general Zoom material?**

There is Unreal-specific material. The Zoom plugin for Claude lives under `partner-built/zoom-plugin` in Anthropic's knowledge-work-plugins GitHub repository, and its `meeting-sdk/unreal` skill includes a file titled "Unreal Reference Map":

```
partner-built/zoom-plugin/skills/meeting-sdk/unreal/references/unreal-reference-map.md
```

The file summarizes two things that Zoom publishes for its Meeting SDK (software development kit) for Unreal. One is the documentation at https://developers.zoom.us/docs/meeting-sdk/unreal/, and the other is the API reference at https://marketplacefront.zoom.us/sdk/meeting/unreal/MSDKUnrealSDKreferencedocs.html. Besides those links, the map gives a count of the pages captured, a description of the API reference, and drift signals to watch.